A slow reporting dashboard at a logistics firm takes a while to draw its charts. Marek, who automates the morning report, wants to know how long a single pause in the browser can last before the next step runs.

The ceiling is 30 seconds. The browser toolset in the Claude beta Messages API has a `wait` tool that pauses for a given time, and `BetaBrowserWaitInput` describes its input. The `duration` field is required and is a number of seconds, with a minimum of 0 and a maximum of 30. A value of 45 would fall outside that range. The input also accepts an optional `tab_id`, the tab to act on, which defaults to the active tab when omitted.

```json
{
  "type": "tool_use",
  "id": "call_7",
  "name": "wait",
  "toolset_name": "browser",
  "input": { "duration": 30 }
}
```